"A plugin's permission hook approved calls" and "tried to allow calls" are messages that Claude Code's `claude plugin eval` command can show while it tests a plugin against a suite of eval cases. Both mean the hook in question is a mod, and that the mod answered `allow` for tool calls that the eval run's own permission check did not allow. To stop the mod from allowing those calls, correct its `tool.check` handler, then run the suite again.